**Workflow run error types (Claude Managed Agents, beta)**

`BetaManagedAgentsWorkflowRunErrorObject` explains why a Claude Managed Agents workflow run, background work started by the session's agent, did not finish. It has a `type` and a `message`. The types include:

- `timeout_error`: the run reached its time limit.
- `program_error`: the plan that the agent wrote failed, or the server refused it.
- `thread_limit_error`: the run exceeded the number of threads a run can create.
- `unknown_error`: the failure has no type of its own.

On `timeout_error`, `message` is a short explanation written by the server that never contains content from the run or its agents.